Lacuna is a knowledge graph of machine learning and AI research. The Claude marketplace listing for its connector, Lacuna Research, names three uses for it: literature review, related work and prior-work checks. The graph holds papers and preprints together with authors, venues and research directions, and Claude reaches it through the tools that the connector provides.